Half of a product description is on screen when the Claude API stream that was supplying it gets interrupted. The text received so far remains, yet the description may be unfinished. A stream that runs to the end closes with the `message_stop` event, which marks the message as complete, while an interrupted one may leave the application with incomplete content. This situation is known as a partial response, and any code that consumes a Claude API stream has to handle it.